**`ZoomSDKInterop.cs` and the missing `IDisposable` pattern**

`ZoomSDKInterop.cs` lacks the `IDisposable` pattern in both the WinForms and the WPF Zoom Video SDK samples, according to the review in the Zoom plugin's "UI Integration Guide for Zoom Video SDK Windows". The review rates this medium severity in each, recommends adding a `~ZoomSDKInterop()` destructor for WinForms, and prescribes the same fix for WPF. For WinForms alone, it adds a low-severity item at lines 468-469: a `_sdkManager != null` check before events, after `Cleanup`.

```csharp
public class ZoomSDKInterop : IDisposable
```